Escalation efficiency looks at whether a Claude support chatbot recognizes that a query needs human intervention and escalates it appropriately. The measurement sets two groups of conversations against each other: those that were correctly escalated, and those that should have been escalated but weren't. From that comparison comes an escalation accuracy figure, for which the suggested aim is 95 percent or higher.